**Referee report on a proposal: "Add a clock to our 12-helper pipeline"**

*Summary.* The authors run a Claude Opus 5.5 lead agent on the Claude API that routinely starts a dozen helpers. They propose Anthropic's elapsed-time technique and forecast savings from Anthropic's team figures.

*What is correct.* The implementation plan matches the technique. All agents read the same clock (stamps such as `[elapsed 252s]`). The sentence "Time matters here: do not spend time that can be avoided, and the earlier a correct result is obtained, the better." ends every helper's brief, and it follows a blank line at the end of the task in the first `user` message. The quoted figures are also right: on the typical task in DRACO, a deep-research benchmark, the sentence and clock gave the team 17% less time and 20% lower cost for a 1.6-point score drop (95% interval 0.3 to 2.8).

*Major concern.* The measured team seldom delegated. Its lead had a tool for starting same-model helpers, with no cap, yet without the sentence and clock it used it in 5 of 300 DRACO attempts, 13 of 1,479 on HLE (Humanity's Last Exam), and 0 of 280 on Anthropic's physics set. These results mostly show a lead working alone under team instructions and tools, which differs from the authors' pipeline.

*Omissions.* On HLE the team's typical time shifted by 3% or less and its score showed no clear change. The baseline also matters: before any changes, the team needed about half a single agent's time on the typical DRACO task and scored 3.3 points lower (95% interval 2.1 to 4.6).

*Minor.* For replication, note that Anthropic's clock started at the first response's first token, not at task start, and helper reports arrived in their own message after the clock rather than within the last tool result.

*Recommendation.* Measure the pipeline directly before forecasting.